**Q: I want Claude Code's subagents to default to Haiku. How do I set that, and will it override agents that already name a model?**

Set `CLAUDE_CODE_SUBAGENT_MODEL`, which accepts an alias such as `haiku` or a full model name:

```bash
export CLAUDE_CODE_SUBAGENT_MODEL='haiku'
```

The value becomes the default model for subagents, agent team teammates and workflow agents that aren't assigned a model another way.

On its own, it won't override agents that already name a model. A model given for a single invocation takes precedence, and so does the `model` field in an agent's definition. That includes a definition whose `model` field is `inherit`. If you want to change that order of precedence, set `CLAUDE_CODE_SUBAGENT_MODEL_FORCE`.